**Making a mining pass checkable**

When Claude mines incident history into draft playbooks, a reviewer needs checks that can be verified, not a summary to trust. Three of them come first in Anthropic's oncall-kit. The mined incident-ID count has to match the `lessons.md` entry count, with no holdout or excluded incident included, and the results are stated. One exact line, "Routing conflicts: none" or "Routing conflicts: [list]", makes silent conflict resolution impossible. A sample row from a correlation table displays its provenance tag. These checks open the mandatory header of the Phase 1 (Mine) gate post in the `oncall-setup` skill.